**What exactly counts as one "task" in task budgets? My support bot gets a question, runs a few tools, then answers.**

That whole sequence is one task. In the Claude API's task budgets beta (header `task-budgets-2026-03-13`), the budget applies to a single agentic turn, which also goes by the name agentic loop. A turn is everything Claude does in reply to one user message that has no tool results in it. Your bot's tool round trips may take several API requests, and all of them belong to the turn that the customer's question opened. With `claude-sonnet-5-6`, for example, the initial reasoning, each tool call, each result you send back and the final answer draw on one shared allowance.